**No SDK in our monitoring service. Which raw HTTP routes do we call?**

*Our monitoring stack speaks plain HTTP. We need queue numbers for a Claude Managed Agents self-hosted environment, plus a way to cancel a single job.*

Two REST routes cover this:

```
GET  /v1/environments/{id}/work/stats
POST /v1/environments/{id}/work/{work_id}/stop
```

The `GET` reads the statistics of the work queue that your workers long-poll. The `POST` stops the one work item named by `work_id`. In both, `{id}` is the environment's `env_...` ID. Send `x-api-key` and the `managed-agents-2026-04-01` beta header on each request; the worker's environment key isn't the credential here. Keep the monitoring service off the worker host, since an organization-scoped API key there would be exposed to the agent's tool calls.